Hana is preparing to present her Model Context Protocol (MCP) proposal alongside her sponsor. Her slides cover only the technical design, and she suspects the reviewers will ask about more than that.

They will. When Core Maintainers review a Specification Enhancement Proposal (SEP), they weigh four things. One is the working prototype, which a SEP needs before it can be accepted. Another is the benefit the change brings to the MCP ecosystem. A third is community support and consensus, which the author is responsible for building. The last is how well the proposal fits the MCP roadmap and design principles. Hana can reorganize her presentation to address each point, for example by running the prototype and summarizing her working group's discussion.